**Finding which agent spawned or resumed a Claude Code subagent**

An OpenTelemetry event from a Claude Code subagent can point back to the agent that started it or most recently resumed it. The pointer is that agent's `agent_id`, the identifier Claude Code gives to subagents in events. Nothing is recorded if the main session was the agent responsible. From v2.1.310, this value is exported on events, not metrics, under the name `parent_agent_id`.